**Q: Besides projects, can I bring my custom setup from the Claude Science app into Claude? I built a lot of skills and Specialists.**

Yes, as optional extras you select while adding your work. You can bring memories about you, Specialists, custom skills (drafts, uploads and GitHub imports all count) and, on Pro, Max and Ultra, the websites you allowed. Each Specialist becomes its own plugin that you switch on or off. Published skills need no moving because they're already in Claude, and featured connectors are part of Claude Science.

Two restrictions apply. On Team and Enterprise, Specialists and custom skills stay where they are if your admin blocks custom skills. With HIPAA compliance enabled, skills, Specialists and memories don't come over.